**Sizing a pass before letting an eval loop run alone**

Before leaving an improvement loop unattended, a developer should know what a single pass involves: the number of eval cases times the repetitions per case on the selected model, and about how many minutes that takes. With that figure in view, the developer makes one decision that settles when the loop stops and how often it checks in. No input is needed between those check-ins. `/claude-api hillclimb`, the workflow for improving a Claude app against an eval, presents that decision as until plateau, one round at a time, or N rounds.